# Onboarding message from a Claude-based vendor to a customer's AWS administrator

A company that offers Claude to its own customers could send a message like this when a customer holds an Enterprise Frontier Safeguards (EFS) bucket on Amazon S3.

Hello,

The attached CloudFormation template comes from the Claude Console. It creates one bucket for retained data, transcripts and review files, a KMS key for that bucket, and seven IAM roles that Anthropic assumes. Please don't deploy the reading copy in Anthropic's documentation, because it shows `o-xxxxxxxxxx` where Anthropic's AWS organization ID belongs.

1. Send us your AWS account ID, bucket name and AWS region first. We register the bucket.
2. Compute `RoleDigest`, the 20 lower-case hex characters tied to this organization id, user profile ID and bucket name. With a user profile ID, this command is required. On a Mac with no `sha256sum`, substitute `shasum -a 256`.

```bash
printf %s 'anthropic-efs:<OrganizationId>:<UserProfileId>/<BucketName>' | sha256sum | cut -c1-20
```

3. Deploy the file unchanged as a single stack, with your user profile ID at the end of the command:

```bash
aws cloudformation deploy --stack-name anthropic-storage-<RoleDigest value> \
  --region us-east-1 --template-file <this file> \
  --capabilities CAPABILITY_NAMED_IAM \
  --parameter-overrides OrganizationId=... BucketName=... RoleDigest=... UserProfileId=...
```

If the Console shows a region other than `us-east-1`, we will tell you, and the command must use it. A bucket outside the region entered in the Console fails "Test setup".

4. Tell us when the deploy is done. We press "Test setup" in the Console; you don't.

`UserProfileId` starts with `uprof_`, and it matters to you directly. It limits the roles to the calls Anthropic makes for you. Without it, they would accept calls for our whole organization, which can include our other customers. A wrong `RoleDigest` means Anthropic cannot find the roles at all.